A scientist's split between tasks for AI and tasks kept for themselves should be known, recorded and revised. Writing it down makes the choice explicit, and the written version is meant to change as the scientist learns more. That guidance is the key takeaway of a 5-minute lesson in AI Fluency for Scientists, a beta course on Claude Academy, titled "Come up with starting use cases for AI".